Someone building an integration for Anthropic's Rust SDK finds a third-party library that would do most of the work. Only a minority of users will ever touch the integration, and she has to decide whether everyone should pull in the library. The anthropic-sdk-rust CLAUDE.md, among its rules for every client library, says to avoid a new runtime dependency unless it is absolutely necessary. It adds that an optional integration doesn't add its dependency for users who don't use it, so people who skip her integration must not receive the extra package.

The file also covers the failure case. Where an optional dependency can be missing at runtime, the code that needs it fails with an error that names the package to install.